Messages go missing in a brewery's internal digest of Cowork sessions. The developer's Python code stores each one in a dictionary keyed by its timestamp and sorts the keys before rendering.

Timestamps can't serve either purpose here. The Compliance API local session messages endpoint (Claude Enterprise only) rebuilds transcripts from captured Claude API calls, and all messages reconstructed from one inference call get that call's `created_at`. Neighbors often tie, so the dictionary overwrites entries and a sort can scramble their sequence.

Keep the order in which the endpoint returned the messages, which is oldest first by default, and record a position if they are stored. For identity, use the message `id`, which stays stable while the turn is retained.

```python
for message in page["data"]:
    rows.append((len(rows), message["id"], message))
```